**AWS vs. Google Cloud: same permission grant for a self-hosted Managed Agents worker?**

The grants differ by platform. A worker is the process on your side that claims work for a `self_hosted` Claude Managed Agents environment and executes its tools.

| Platform | What to grant | Where |
|---|---|---|
| Claude Platform on AWS | Managed policy `AnthropicSelfHostedEnvironmentAccess` | Attached to the worker's principal |
| Claude Models on Google Cloud (Anthropic managed) | `roles/claude.user` | On the project |

Watch the reach of the Google Cloud role. It applies to every workspace in the project, so a worker holding it is not confined to the one workspace it serves.